A freelance assistant who handles marketing for a bicycle shop wants to know which parts of the shop's online listings will end up where in a finished post, so he can tidy the right ones first.

The shop uses Shopify, and the social-content-engine skill in Anthropic's small-business plugin maps Shopify product fields to specific content uses. Claude is told to read products and their variants, then use the fields this way:

- `title` feeds the headline slot and the caption subject.
- `images[].src` feeds the design's image slots.
- `variants[].price` supplies the price in the caption or in a price slot.
- `tags` and `product_type` are used to group products into a theme.

For the bicycle shop, a product's name therefore becomes the headline, and tags and product types are what gather related items into one themed post.